**A reference needs an entry to point to**

A developer of a game asset pipeline wants a lean tool list. She deletes the wait tool from `tools` and plans to introduce it mid-conversation, just when slow texture renders are in flight, using a `tool_addition` block.

The Claude Messages API doesn't allow that for async tools. A `tool_addition` block can't define the wait tool. It can only refer by name to the wait tool's entry in `tools`, as this `system` message does:

```json
{
  "role": "system",
  "content": [
    {
      "type": "tool_addition",
      "tool": { "type": "tool_reference", "name": "wait" }
    }
  ]
}
```

The `tool_reference` names an existing entry, so she keeps the wait tool in `tools`. The block is useful for bringing the tool back after a `tool_removal` block withdrew it. If `messages` contain a running or late result and `tools` has no such entry, the API returns a 400 error.